**Q: I'm nervous about FX. I figured Claude Cowork would have to go look up an exchange rate somewhere, and it might not be the one we booked at. Can I control that?**

Yes, by supplying the reference data yourself. Put your FX rate sheet, for example `fx-rates-mar-2026.xlsx`, in the working folder that Claude Cowork reads from. Cowork then takes the month-end rate from the file you trust instead of from a number it looked up. In the prompt, ask it to "Normalize FX to USD at the month-end rate." If the sheet lives in a shared close folder, the optional Google Drive connector can read it from there.